# Worked example: duplicate callbacks and stuck video in a Zoom Video SDK Flutter app

Suppose a developer has a Flutter app on Zoom's Video SDK with two symptoms. After a user leaves and rejoins, each callback fires twice, and sometimes a video stream's state stops changing. The developer opens the Video SDK Flutter 5-Minute Preflight Runbook from the Zoom plugin in `anthropics/knowledge-work-plugins`.

She begins with the runbook's three quick probes. The first asks that token issuance and the join flow succeed once end-to-end, and in her app they do. The second asks that audio/video publish-subscribe operations finish with the expected callbacks, and the third asks that leave/rejoin work with no leaked listener or stream state. Her app misses on both.

The doubled callbacks lead her to the cleanup check. It calls for leaving or ending the session, releasing helper and client resources, and removing listeners so that a rejoin does not produce duplicate callbacks. She inspects her leave path for each of those actions.

For the frozen video she turns to the fast decision tree, where stuck media state indicates either a listener binding or ordering issue, or a permission or device problem. She checks where her listeners are bound, then looks at permissions and devices.

Last, she reviews state handling against the runbook's three rules. She confirms that user/session IDs are the keys for participant state, that subscribe/unsubscribe transitions are reconciled across video, audio and share streams, and that reconnects and device changes are treated as first-class state transitions. With those reviewed, she runs the probes again.